In the roadmap of tres-onboarding, a skill of the TRES Finance plugin for Claude Code, the last three of the 8 steps deal with addresses and aggregation. Step 6, Export Unidentified Addresses, extracts 3rd-party addresses from transactions. Step 7, Import Contacts, labels the identified addresses and imports them back into TRES. Step 8, Rollup Rules, sets up transaction aggregation for high-volume wallets.